A sandbox configuration created for a finished project stays around in Claude Managed Agents (beta) until the developer acts, because environments persist until they are archived or deleted. With the Python SDK, the developer can first see what exists and inspect one entry:

```python
environments = client.beta.environments.list()
env = client.beta.environments.retrieve(environment.id)
```

Making that environment read-only and closed to new sessions is done by archiving, and removing it is done by deleting:

```python
client.beta.environments.archive(environment.id)
client.beta.environments.delete(environment.id)
```